Before a network administrator can write the allowlist that limits which Claude for Government tenants are reachable, they need the identifier of their own agency's tenant. Onboarding is where Anthropic supplies it. If it can't be located later, a request to Anthropic support for the deployment's ID is the way to obtain it. That identifier is the tenant ID, the value placed in the `Anthropic-Allowed-Tenant-Ids` header for tenant restrictions.